**Git and release prompts in Claude Code**

Claude Code handles git and release tasks from plain prompts, including merge conflicts, commits, release notes, and GitHub Actions workflows. One example prompt for each, in that order:

```text
resolve the merge conflicts in this branch and explain what you kept from each side
```

```text
commit these changes with a message that summarizes what I did
```

```text
compare v2.3.0 to v2.4.0 and draft release notes grouped by feature, fix, and breaking change
```

```text
write a GitHub Actions workflow that runs the tests and deploys to staging on every push to main
```

Details such as the version numbers are examples, so substitute your own before sending.